**How do I get Claude Code's audit events into our SIEM?**

Set `OTEL_EXPORTER_OTLP_LOGS_ENDPOINT`, the variable that tells Claude Code where to export OpenTelemetry events over OTLP (the OpenTelemetry protocol). You have two possible targets: the SIEM's own OTLP receiver, or an OpenTelemetry Collector that forwards to the SIEM's native ingest API.

```bash
export OTEL_EXPORTER_OTLP_LOGS_ENDPOINT=https://siem.example.com:4318/v1/logs
```

Telemetry and the logs exporter also have to be on, with `CLAUDE_CODE_ENABLE_TELEMETRY=1` and `OTEL_LOGS_EXPORTER=otlp`.

One exception changes the approach. For sessions that export to the Enterprise Admin Console's collector, skip this setup and forward events to your SIEM from that collector.